**I build tooling around Claude Code subagents. Which releases gave me hooks for when they start and stop, and what else came for agents around then?**

The two releases to know are 2.0.42 and 2.0.43. Claude Code 2.0.42 added the `agent_id` and `agent_transcript_path` fields to `SubagentStop` hooks. Claude Code 2.0.43 followed with the `SubagentStart` hook event, along with three field additions. Custom agents gained a `permissionMode` field. A skills frontmatter field made it possible to declare skills that auto-load for subagents. Finally, the `PreToolUseHookInput` and `PostToolUseHookInput` types both received a `tool_use_id` field.